**Get Session (Amazon Bedrock)** is a beta Claude API endpoint that retrieves a single Managed Agents session running on Amazon Bedrock. The call uses the HTTP GET method, and its only path parameter is `session_id`, a string that holds the unique identifier of the session being retrieved. A developer substitutes the real identifier, such as `sesn_011CZkZAtmR3yMPDzynEDxu7`, for the placeholder in the path.

```
GET /anthropic/v1/sessions/{session_id}
```